Supplying a working credential is how you clear HTTP 401 `authentication_error` on the Claude API, and there are two routes. If you have an API key, place it in the environment variable `ANTHROPIC_API_KEY`:

```bash
export ANTHROPIC_API_KEY="<your key>"
```

If you prefer to log in from the command line, create the SDK client with an empty constructor and authenticate beforehand through the `ant` CLI by running `ant auth login`.